**Q: I'm new to month-end close. We paid for insurance and software up front, so how would the journal-entry skill in Anthropic's finance plugin move that cost into expense?**

You would use the `prepaid` entry type, which the journal-entry skill (anthropics/knowledge-work-plugins) defines as amortization of prepaid expenses. The skill tells Claude to pull the prepaid amortization schedule and calculate the period's amortization for each prepaid item. The debit goes to expense accounts by type, such as insurance, software or rent. The credit goes to the prepaid expense accounts. For the fourth quarter of 2024, the request would be:

```
/je prepaid 2024-Q4
```

The skill says qualified financial professionals should review all entries before posting.